`(537.5, 760.0)` is the exact center of a 1075x1520 A4 page image, yet a standard-resolution-tier Claude model would report a table corner there as (462, 653.5). The Claude API resized the page to 924x1307, and 462 / 924 and 653.5 / 1307 both equal 0.5. Scaling those fractions by 1075 and 1520 restores the original position. The division is done by `to_relative_coordinates(x, y, original_width, original_height, max_edge=1568, max_tokens=1568)`, a Python helper you define, here with its standard-tier defaults:

```python
rel_x, rel_y = to_relative_coordinates(462, 653.5, 1075, 1520)
print((rel_x * 1075, rel_y * 1520))  # (537.5, 760.0)
```